After a laptop went missing, a robotics lab replaced the key that signs workers' tokens in self-hosted Claude Managed Agents. Restoring an older backup would bring the previous key back, because that key is stored in the database. Deleting the restored key makes the server generate a new one at startup.

On Kubernetes, connect to `<database>` as `<role>`, both named in the server's connection string, and run:

```sql
DELETE FROM store_config WHERE key = 'worker_token_key';
```

On Docker Compose, run this from the old Compose directory:

```bash
echo "DELETE FROM store_config WHERE key = 'worker_token_key';" \
 | docker compose exec -T postgres sh -c 'psql -U "$POSTGRES_USER" -d "$POSTGRES_DB"'
```

Do this after the swap and before starting the server. It is needed only if the key was replaced since the backup.